Omar is a product manager who wants to try two versions of a pricing page. He doesn't know whether legal cares, and the question feels too small for a formal request.

The Product Counsel Plugin in Anthropic's claude-for-legal repository has a triage command for quick questions like his, `/product-legal:is-this-a-problem [question]`:

```
/product-legal:is-this-a-problem "Can we A/B test the pricing page?"
```

It gives a same-minute answer calibrated to the company's risk table. That table is the calibration the plugin's cold-start interview learned from past launch reviews, so the reply reflects what Omar's company blocks.

The command is designed for product managers to self-serve, so Omar can run it himself. It answers fast, and it routes the question to a real review when it should. As with every output of the plugin, the answer is a draft for attorney review and not a legal conclusion.